**Adding the bash tool to my Claude API request got me a `tool_use` block, but no command ever ran. What am I missing?**

The execution side, which is yours to build. The bash tool (`bash_20250124`) is a client tool: Claude chooses the command, and your application owns the shell process, the timeout and the safety checks. A minimal implementation has four steps:

1. Create a persistent bash session, meaning one long-lived process that runs every command.
2. Process Claude's tool calls by reading each `tool_use` block and running its command or restarting the shell.
3. Return the result to Claude as a `tool_result` in a `user` message.
4. Implement safety measures, such as validating commands against an allowlist and isolating the session in a container or virtual machine.